# Email to the network team: please hold the direct route for our MCP tunnel

Hi Dana,

You asked whether the direct route to Anthropic can close now that our Claude Enterprise MCP tunnel logs show `relay authenticated`. Please keep it open for now.

That line shows only that Anthropic accepted the tunnel's connect token. A tunnel client that never received the forward proxy's address connects to Anthropic directly and passes the same log check. If your team or our egress policy closed the route, such a client would lose its connection. The result we are waiting for is the client's `doctor` check, passing on every pod:

```bash
kubectl -n mcp-tunnel exec <pod> -c tunnel-client -- \
  /tunnel-client doctor --config /etc/tunnel-client/config/tunnel-client-config.yaml
```

A pass means that each of the two `relay.anthropic.com` hostnames has a `path` line naming your proxy and an `auth` line that starts with `OK`.

You also asked which installs need the egress policy cleanup on our side. It applies under one condition: the stack is running, and the forward proxy was added under `mcpServers` in the Helm chart's egress policy. Our Helm install fits that description, so it gets the cleanup.

Once `doctor` passes everywhere, and not before, I will take three steps:

1. Set `networkPolicy.egress.anthropic` in `values.yaml` to the proxy's IP ranges and port.
2. Take the proxy, and only the proxy, out of `networkPolicy.egress.mcpServers`.
3. Apply the change to the running tunnel stack, since saving the file isn't the end of the procedure.

Could you send me the proxy's IP ranges and port for step 1? I will write again when all pods have passed the check.

Thanks,
Ilse